**Which WebSocket messages does the listeners feature use?**

Three. The email-agent demo (anthropics/claude-agent-sdk-demos, TypeScript) specifies listeners, which are scripts that run when an event such as `email_received` occurs, and it tells their WebSocket messages apart by a `type` field:

- `listener_notification` is sent when a listener is triggered, and carries the message to show the user.
- `listeners_update` broadcasts the active listeners as an array of `ListenerConfig` objects.
- `listener_toggle` travels from client to server to enable or disable one listener.

A frontend therefore displays `listener_notification` payloads as alerts, reads the list of listeners from `listeners_update`, and sends `listener_toggle` itself when the user clicks a listener's Enabled/Disabled button.